"Continue with SSO" is the login option that signs a user in to Claude or Claude Console through single sign-on (SSO), which is available for Team plans, Enterprise plans and Console organizations. If the organization requires SSO, users must choose this option to reach their accounts. If SSO is set up but not required, it appears as one of two choices, the other being "Continue with email."